The yielded assistant message is what keeps the Claude SDK tool runner (beta) from being a black box. Although the runner automates the cycle of API calls and tool execution, every iteration hands your code Claude's message before the requested tools run, which leaves room to intervene. Many control needs are therefore met without a hand-written loop, among them inspecting or changing tool results and retrying a turn. Human-in-the-loop approval is the exception among these controls, and the manual agentic loop is recommended for it.